`model_request_failed_error`, for either of the two causes that the Managed Agents errors page lists, is a stop when it occurs on the primary thread of a Claude Managed Agents (beta) session with async tools. The reason is that each cause is an `exhausted` error from a model request, where `exhausted` means a `session.error` event whose `retry_status` has that type. Neither cause is among the errors at which the server ends the thread's scripts and closes their calls.